**Q: What happens if there's a typo in `allowedProviders`? Does Claude Code fall back to allowing everything?**

It doesn't fall back. When Claude Code (v2.1.285 or later) meets a name in this managed list that isn't a known provider, it drops that entry, reports it, and keeps enforcing the remaining ones. With `["anthropic", "bedrok"]`, only `"anthropic"` would be permitted.

The riskier case is a list with nothing valid left. If the array is empty, or all of its entries are unrecognized, every provider is refused and Claude Code won't start on that machine. An empty array is therefore not the way to lift the restriction; any provider is allowed only when the key is unset.